**Q: People were already shipping interfaces over MCP without any official standard. What did formalizing it as MCP Apps solve?**

SEP-1865 (created 2025-11-21), the proposal for MCP Apps, named four problems with leaving UI delivery in the Model Context Protocol unstandardized:

- Servers could not reliably expect UI support via MCP.
- Each host might implement slightly different behaviors.
- Security and auditability patterns were inconsistent.
- Developers had to maintain separate implementations or adapters for different hosts, for example one for MCP-UI and another for OpenAI's Apps SDK.

The proposal addressed these limitations with MCP Apps, an optional, backwards-compatible extension through which servers deliver interactive user interfaces to hosts under one open standard.